EFS onboarding, where EFS stands for Enterprise Frontier Safeguards, is how a platform that serves Claude to its customers asks Anthropic to approve one of them. The thing submitted for approval is the customer's user profile, the Claude Platform record that the platform creates for that customer. The request and the approval are separate events. In the time before Anthropic approves the profile, Anthropic can refuse that customer's requests in any workspace with EFS on.